**Q: I just installed the regulatory-legal plugin from anthropics/claude-for-legal. I assumed the `reg-feed-watcher` skill only runs on a schedule. Is that right?**

No, the scheduled agent is only one of its triggers. The skill's description also says to use it when you say "check the feeds", "what's new" or "regulatory update", and when you manually paste in a regulatory development for classification and diff. Its job is to pull the feeds, filter by materiality and output what is left. The skill is explicit that the filtering step is the point: "The filter is the value — unfiltered feeds are noise." What you get back is a list narrowed by the materiality threshold in your plugin configuration.